# Q&A: is my Claude Code version new enough for this `/claude-api` subcommand?

`/claude-api` is a skill bundled with Claude Code, and its subcommands have different minimum versions.

**We are on v2.1.240. Can we move to a newer model, SDK and API version?**
Two of the three. `migrate`, which updates existing Claude API code to a newer model, predates v2.1.221. `upgrade`, which takes your Anthropic SDK to a new major version and adapts code to its breaking changes, needs v2.1.236. `api-version`, which updates code for a newer API version and then switches requests to it, needs v2.1.307.

**Which `managed-agents-onboard` forms work before v2.1.290?**
The bare form, a walkthrough for creating a new Managed Agent, which predates v2.1.221. From v2.1.290 you can add a `<url>` to build the agent that page describes, or a `<quickstart-name>` such as `deep-researcher` to build a Console quickstart template. One word that matches no template makes Claude list the valid names.

**What does `managed-agents-secure [<agent-id>]` need?**
It needs v2.1.304 or later and the `ant` CLI. It compares one Managed Agent's settings with the Secure your Managed Agents deployment guide and reports matches and differences.

**Did the cost and latency workflows arrive together?**
No. `cost-optimize` (v2.1.247 or later) profiles Claude API spend and proposes savings one change at a time, drawing on options such as prompt caching, batch processing, effort, model choice, and trimming unneeded input and output tokens. `latency-optimize` (v2.1.319 or later) locates where time goes in existing code and proposes changes that cut people's wait.

**When can we run `preserved-thinking-migration`?**
From v2.1.282. It finds edits to earlier turns, the system prompt or the tool list that invalidate preserved thinking blocks, measures the reasoning each edit drops, and proposes fixes singly, re-measuring after each change.